**Q: Oops, a teammate pasted our Claude Console Admin API key into a public repo. We deleted the key within the hour, so are we fully safe now?**

That depends on whether **Allow API keys to perform sensitive actions** was on in your Claude Console organization. This setting lets API keys send Admin API requests that change who has access. With it on, whoever found the key could have invited themselves to your organization as an admin, and deleting the key wouldn't remove them.

Check the setting on the Security page (platform.claude.com/settings/security). If it was on during the leak, look for admins or invites that you don't recognize. With the setting off, no API key can perform sensitive actions such as inviting someone.